A deal coordinator notices that his list of pre-closing tasks contains only third-party permissions and suspects other items are missing. The diligence-issue-extraction skill in Anthropic's claude-for-legal corporate-legal plugin says its handoff to the closing-checklist skill is not limited to third-party consents. It names five kinds of pre-closing action:

- shareholder votes or other corporate approvals;
- regulatory filings and approvals;
- counterparty consents, including change-of-control, anti-assignment and MFN-triggering consents (MFN means most favored nation);
- releases, terminations or pay-offs, such as employment releases tied to change of control, payoff letters and lien releases;
- escrow or holdback mechanics, meaning an indemnity escrow, an R&W insurance deliverable, or a holdback tied to a specific issue.

Every finding with a pre-closing action tag should reach closing-checklist, whether or not it is labeled "consent."